**Are thread streams any better at resuming previews?**

*I know the session-level stream in Claude Managed Agents won't resend preview text after a reconnect. I figured per-thread streams might buffer it, so I planned to switch to those.*

Switching won't help, because both stream types follow the same rule. Event deltas, the beta incremental text previews, are delivered only to the connection that opted in with `event_deltas[]`, and only while that connection stays open. Reconnecting to `GET /v1/sessions/{session_id}/events/stream` or to `GET /v1/sessions/{session_id}/threads/{thread_id}/stream` replays none of them.

A reconnected stream counts as a new connection, so it also receives no deltas for an event whose model request had already started. The complete text comes from the buffered `agent.message` event instead.